**Claude Opus 5 with prompts written for Claude Opus 4.8**

Claude Opus 5 performs well out of the box when given existing Claude Opus 4.8 prompts, so those prompts are a sound starting point. Effort defaults need more care. Effort is the parameter that sets how much the model thinks, and any default carried over from a prior model should go through a fresh effort sweep, which means comparing the effort levels on the developer's own evals. Claude Opus 5 itself defaults to `high`.